**Q: Checking my understanding: in the NIH/FDA protocol template that ships with Anthropic's Clinical Trial Protocol skill, the enrollment numbers in Section 5.5 are supposed to match the sample size calculation elsewhere in the protocol, correct?**

Correct. For Section 5.5, "Strategies for Recruitment and Retention," the template suggests giving the target study sample size broken down by gender, race and ethnicity, and age. It also suggests identifying how many people you anticipate screening, including women and minorities, in order to reach the target enrollment. Those figures should be consistent with Section 9.2, Sample Size Determination. The template lets you place this information either in Section 5.5 or in the manual of procedures (MOP).